**Why would a Compliance API local session transcript show two marker messages and then skip some of the history the client resent?**

That pattern follows a mid-session history rewrite, such as context compaction. When the client rewrites or compacts its conversation history, the transcript inserts a marker message (`provenance.type` of `synthetic_marker`) at that point and continues with the new content the client sent.

The second marker appears when two conditions hold: your Claude Enterprise organization has a finite retention period, and the new content includes assistant messages. The transcript then withholds the new content up to and including its last assistant message, notes this with the second marker, and shows only the user messages after that point, followed by the rest of the session.